Liam fixed a rounding bug by hand after an automated review flagged it in his payroll script, and he also moved a module around. He pushes and wants to know how the reviewer will notice.

On a later push, the pull request review crew from anthropics/claude-quickstarts reruns each earlier proof test (the failing test that proved a bug) on the new head, with no model call. If the test now passes, the comment says the bug was fixed since. If it still fails, the finding stays in the comment.

Should Liam's move stop a test from running, that finding reads "its test no longer runs here; a person decides". It leaves the exit code and still counts for people. A finding that was never proven stays in the comment's folded list, with no test run again.